Batch processing through Claude's Message Batches API is asynchronous. When an application submits a group of PDF requests, for example with `client.messages.batches.create` in the Python SDK, that call creates the batch, and Claude's analysis of the documents becomes available afterwards. Two tasks remain for the application: checking the progress of the batch, and retrieving the results once processing has ended.